The invoice-chase skill in Anthropic's Small Business plugin names the result it is built to avoid: the business owner rewriting a payment reminder by hand. In the skill's own words, "A correctly firm reminder that doesn't sound like the owner still gets rewritten by hand, which is the outcome the skill exists to prevent." By this account, correct firmness alone does not make a draft usable.